**Which activity type matches which login or logout**

A person who signs in successfully through Google, Apple or Microsoft appears in the Claude Compliance API activity feed as `social_login_succeeded`. Single sign-on (SSO) has more stages: the start of the flow is `sso_login_initiated`, success is `sso_login_succeeded`, failure is `sso_login_failed`, and use of a second factor magic link is `sso_second_factor_magic_link`. Ending access has two names. Signing out of one session or all of them is `user_logged_out`, and revoking one specific session is `session_revoked`. `GET /v1/compliance/activities` returns these entries.

```
GET /v1/compliance/activities?activity_types[]=user_logged_out&activity_types[]=session_revoked
```